**Creating the demo agent and self-hosted environment**

Five webhook-started providers in the `anthropics/claude-quickstarts` repository, Modal among them, share one directory: `managed-agents/self-hosted-sandboxes/webhook-demo/`. It declares a demo agent in `agents/webhook-demo.md` and a self-hosted environment in `environments/webhook-demo.yaml`. These need creating just once, no matter which provider is deployed. The environment key is a separate step that follows, done in the Console (Environments -> the environment -> Keys). The command that presents a plan, creates both resources after approval and writes their IDs to `claude-lock.json` is run from that directory:

```sh
ant apply .
```